To find Anthropic's detailed documentation for Claude Mythos 5, 5.1 or 5.2, look for the document that also names the Claude Fable model with the matching version number. Version 5 of both models is at https://www.anthropic.com/claude-fable-5-mythos-5-system-card, version 5.1 is at https://www.anthropic.com/claude-fable-5-1-mythos-5-1-system-card, and version 5.2 is at https://www.anthropic.com/document/claude-fable-5-2-mythos-5-2-system-card. These three documents are the shared Fable and Mythos system cards, with titles such as Claude Fable 5.2 and Mythos 5.2 System Card.